A researcher whose nf-core pipeline has crashed may need to read an exit code, sort out Singularity on an HPC system, recover from a pipeline failure, or handle a problem particular to RNA-seq, Sarek or ATAC-seq. Short fixes for all of these, along with advice on managing resources and finding help, are collected in one document: the nextflow-development skill's troubleshooting reference, which ships with the bio-research plugin in Anthropic's knowledge-work-plugins repository on GitHub.